**A teammate says that if our organization has ZDR, every Claude feature falls under it, Managed Agents included. True?**

No. Claude Managed Agents, which is in beta, is not eligible for zero data retention (ZDR). There is a single exception: self-hosted Managed Agents under Legacy ZDR.

A Managed Agents session is a stateful resource. Its transcript persists until you delete it, so finishing a run does not remove the history. Deletion is something you do yourself. The recommended routine is to copy the events you want to keep into your own logs and then delete the sessions you no longer need.